Repeating the same logging lines around every Claude API call spreads one concern across many places in a codebase. Custom retry rules, annotations added to outgoing requests, and resending a declined request to a fallback model have that same shape: each touches many calls. The Anthropic SDK handles such work with a hook that sees a request before it is sent over HTTP and sees the response once it arrives, and that may alter either one. This hook is called middleware, or an interceptor.